**Reading the usage object: is the Claude prompt cache being hit? (Python SDK)**

Every Messages API response reports how its input was processed. With the Anthropic Python SDK, one line after the call prints that report as JSON:

```python
response = client.messages.create(
    model="claude-opus-5-6",
    max_tokens=1024,
    system=[
        {
            "type": "text",
            "text": "...long system prompt",
            "cache_control": {"type": "ephemeral"},
        }
    ],
    messages=[{"role": "user", "content": "Which plan includes priority support?"}],
)
print(response.usage.model_dump_json())
```

Three fields matter. `cache_creation_input_tokens` counts tokens written to the cache, `cache_read_input_tokens` counts tokens read from it, and `input_tokens` here covers the uncached user message.

| Request with the cached system message | `input_tokens` | `cache_creation_input_tokens` | `cache_read_input_tokens` |
|---|---|---|---|
| First | user message only | entire system message | 0 |
| Later, within the cache lifetime | user message only | 0 | entire system message |

A small `input_tokens` value appears in both rows, so it says nothing about whether the cache was hit. The two cache fields tell a write from a read, because the system message's token count moves from one column to the other.

Tool definitions shift in the same way. Suppose a request places one `cache_control` marker on the final tool in its `tools` array. That tool and every tool listed ahead of it form one cached prefix. Their combined tokens show up as cache creation on the first call, then as cache reads on subsequent calls made before the entry expires.